While auditing old cron jobs, a site reliability engineer named Tobias finds a script that swaps out an MCP tunnel's credential every quarter. It has run without trouble, and he wonders whether he can leave it untouched indefinitely.

He cannot. The script calls `POST /v1/organizations/tunnels/{tunnel_id}/rotate_token`, the Rotate Tunnel Token endpoint of the Claude Admin API, and that endpoint is deprecated. Its successor is `/v1/tunnels` on the Claude API, and the Admin API endpoint will be removed once a migration window ends.

For now the job keeps working with the `mcp-tunnels-2026-05-19` beta header and the `org:manage_tunnels` scope. Tobias should schedule a move to `/v1/tunnels` before removal. That move changes the credentials too: the replacement uses the `anthropic-beta: mcp-tunnels-2026-06-22` header and a WIF token that carries the `workspace:manage_tunnels` scope.